Reliable self-service across an entire company is the goal stated by one database plugin in the Claude marketplace. Its listing claims that context management, observability and comprehensive access controls make Claude an enterprise-ready AI Data Analyst. The plugin making this claim is Blaze SQL, which lets Claude query a company's database or warehouse and is also written BlazeSQL.